**The `date` parameter of Get Plugin Usage**

`date` picks the single UTC day that `GET /v1/organizations/analytics/plugins` (Claude API, beta) reports on. It is written as YYYY-MM-DD and cannot be earlier than 2026-01-01.

```
GET /v1/organizations/analytics/plugins?date=2026-01-15
```

Data usually lags by one day, though the lag varies by query. Asking for a day that is too recent returns an error naming the latest available day. Figures may be revised by a few percent over the following days.